**Seeing what Claude wrote, which tool it used and how many tokens it spent**

Checking a finished beta Skills request means viewing Claude's text, any tool calls, and the tokens consumed. The October 14, 2025 Claude Cookbook Skills tutorial does this in Python by branching on each block's type: `"text"` blocks expose `text`, while `"tool_use"` blocks expose `name` and an `input` that gets previewed.

```python
for content in response.content:
    if content.type == "text":
        print(content.text)
    elif content.type == "tool_use":
        print(content.name)
        if hasattr(content, "input"):
            print(str(content.input)[:200])
print(response.usage.input_tokens, response.usage.output_tokens)
```

The blocks live in `response.content`, and the counts are `response.usage.input_tokens` and `response.usage.output_tokens`.